# Worked example: answering a team lead's requests about Claude Tag

A support team lead sends the Claude organization's Owner three requests about Claude Tag, the Claude app in Slack. The Owner checks each one against the controls that exist.

**Request 1: "Give each of my agents a personal spending cap in `#support`."**
Per-member caps on channel work aren't available. Spend limits apply at two levels, the organization and the channel, so the closest option is a limit on `#support` as a whole. The Owner adds that one-to-one direct messages (DMs) are billed differently. If an agent has connected a Claude account, their one-to-one DM usage bills to their own seat and follows that seat's usual limits.

**Request 2: "Attach our ticketing credentials to the group DM where the shift leads talk."**
Credentials reach Claude through an access bundle, and a bundle can't be attached to one group DM. The lead then asks to turn Claude off in that conversation, or in group DMs generally. Neither is possible in isolation. A single group DM has no off setting, and Claude can't be stopped from answering in group DMs without also stopping it in one-to-one DMs or the workspace's channels. Work done in a group DM bills to the organization.

**Request 3: "Make Claude follow the session-length policy we set in Slack."**
The organization's Slack session-length policy is not enforced on Claude Tag, so the Owner reports that the policy doesn't apply there.

The Owner's reply proposes a channel-level spend limit and suggests moving the shift leads' ticketing work into a channel, where a bundle can be attached.